**Q: So in escalated `/math-proof:siege` rounds, workers can cite known theorems, but the judge shouldn't ask them to dig up a published proof. Do I have that right?**

That's right. The Escalation rule of the math-proof plugin's siege skill, which applies from round ESC_ROUND until a complete written proof or refutation of the goal is in hand, tells the judge not to spend a query asking a worker to recall or reconstruct a proof from the literature. This covers the [GOAL] claim and anything else. The skill's reason is that the workers have no library to consult, and such a task gives them nothing to reason with. Invoking known theorems inside an actual attack on the problem is treated as a different matter and is fine.